Two friends compare setups. One is a freelancer who runs Claude Code on his laptop against his own projects. The other works at a company whose Agent SDK service processes customer data for many tenants on shared infrastructure. The freelancer worries that he should be copying her locked-down architecture, and she wonders whether his simple setup would have been enough for her team.

Neither should copy the other, because not every deployment needs maximum security and their requirements differ. The options run along a range. At one end are Claude Code's built-in security features, such as the permissions system and sandbox mode. At the other end are hardened production architectures that add isolation, credential management, and network controls. Each of them chooses the point on that range that fits the situation.